**`sshTransport` in Claude Desktop**

`sshTransport` is the Claude Desktop configuration key that chooses which SSH client a Windows device uses for SSH remote sessions. It has three states:

- Unset: OpenSSH for new hosts and new PCs (the default from Claude Desktop 4.16336.0; earlier versions default to the built-in client for every host).
- `system-openssh`: OpenSSH for every host.
- `builtin`: Claude Desktop's built-in SSH client for every host.

With `builtin`, an `sshClientPath` that starts with `%LOCALAPPDATA%\` has to be removed, or SSH connections fail.